`/design-sync` in Claude Code signals a missing requirement in three ways: it says it can't publish, it offers only to build locally, or it ends by saying it can't reach standalone projects. The requirements cover version, telemetry and feature-flag settings, session type, organization settings on Team or Enterprise, access to an existing artifact, and size. Fix whichever is missing, start a new session, and run `/design-sync` again.